**Q: I'm new to the Zoom Windows Meeting SDK. Is there a standard order for adding a feature like muting, or do I just start calling functions?**

There is an order. The partner-built Zoom plugin for Claude, in the anthropics/knowledge-work-plugins repository, has an architecture guide for the Windows Meeting SDK that teaches its pattern through an audio mute/unmute example in three steps. First, read the feature's header file to see which interfaces it declares. Second, implement the event listener, the class whose callbacks react to the feature's events. Third, use the feature: get the controller (the object that carries the feature's actions), register the listener with `SetEvent`, and then call the controller's methods.

```cpp
IMeetingAudioController* audioCtrl = meetingService->GetMeetingAudioController();
audioCtrl->SetEvent(new AudioEventListener());
audioCtrl->MuteAudio(0, true);
```